`btgt_` is the prefix on the `id` of a Bundle target, the object returned when a Bundle (a named set of access for Claude) is attached in Slack with the Claude Tag API. The API is in beta for Claude Enterprise organizations only. Detaching later needs this ID and the Bundle's ID together. For a channel, the response has these fields:

```json
{
  "type": "slack_channel",
  "id": "btgt_011CZkZpBv9yQd6wKhAr8MnU1CZkZwPd5fSj8tMxUr3ZcH",
  "slack_channel_id": "slch_011CZkZmRt4vNq8sHbYw2KdX",
  "created_at": "2026-10-19T16:21:44Z"
}
```